Priya runs infrastructure for a logistics startup, and her team already keeps its setup in Terraform. She wants her configuration to read a list of the Claude Managed Agents deployments that exist, without creating or changing any of them.

The Anthropic Terraform provider (`anthropics/anthropic`, a public beta that may have breaking changes) offers the `anthropic_beta_deployments` data source for this. It lists deployments and returns them in `items`, a read-only attributes list. Every argument is optional, so an empty block is valid:

```hcl
data "anthropic_beta_deployments" "all" {}

output "deployment_names" {
  value = [for d in data.anthropic_beta_deployments.all.items : d.name]
}
```

When Priya later wants a narrower list, she can add any of the seven optional arguments: `agent_id`, `betas`, `created_at_gte`, `created_at_lte`, `include_archived`, `max_items` and `status`.